`BetaMessageContentParam` can wrap serialized JSON, and that is how a yielded response is re-sent in the C# SDK's beta tool runner for the Claude API. Calling `PushMessages()` stops the runner from appending the turn itself, so the assistant message is rebuilt from each block's `Json` property and placed in a `BetaAssistantMessageParam`.

```csharp
var assistantTurn = new BetaAssistantMessageParam
{
    Content = new BetaMessageContentParam(
        JsonSerializer.SerializeToElement(
            message.Content.Select(block => block.Json).ToArray()
        )
    ),
};
```

The resulting value is the first argument to `runner.PushMessages(...)`, ahead of the tool result.